Reports get viewed on a screen and set against earlier weeks' runs, and that use decides the format for an owner whose stored output preference is "Best for skill." In that case Claude chooses the visual artifact, which is the house-style HTML version of the report page. The rule and its reasoning belong to report-builder, one of the skills in Anthropic's Small Business plugin.